`/claude-api prompt-audit` can do more than a read-only pattern review of a Claude API prompt: it also includes billed checks, and it can produce a full report and a diff. The `/claude-api latency-optimize` workflow uses none of those extras when someone simply asks whether a prompt can be shorter or cleaner. It runs the audit read-only, asks no questions, and folds the findings into a brief answer that gives the location, the pattern and the suggested edit.